No-click sign-in to an administrator-managed MCP server can come from either of two places in Claude Desktop (20.10192.0 or later, with **OAuth** set to **Bring your own client**). When the user's Windows account should do the signing in, the key is `oauth.autoConnect`, shown as the **Auto-connect** switch. When the identity provider behind the user's Claude Desktop sign-in should do it, the key is `oauth.enterpriseManaged`, shown as **Auto-connect with your identity provider**. Neither is on by default.